**Worked example: what Claude sees in a mailbox with blocked labels**

Dana's company uses sensitivity label blocking, in beta for Claude Enterprise plans, and has one Microsoft Purview label on its blocked list. She works with Claude through the Microsoft 365 connector.

**She opens an unblocked email that has a blocked Excel attachment.** Claude can see each attachment's name, type, and size, the blocked workbook included. Opening the workbook is refused.

**She searches the whole mailbox just after a message was labeled.** If Microsoft's search index doesn't hold the label yet, the results can show that message's subject, sender, recipients, and date. A file search at that stage can return a blocked file's name. Labeled email sitting in her Sent Items or Drafts might also still appear in a whole-mailbox search.

**She lists a SharePoint folder.** The blocked file shows up with its name, size, modified time, and link, as it would in a OneDrive listing. Claude can't open it.

**She asks about a meeting whose invitation email is blocked.** Calendar events aren't checked, so Claude can still read the meeting as a calendar event. Teams messages, meeting transcripts, and SharePoint pages and lists are unchecked as well.

**She has Claude create an inbox rule.** The rule acts on mail that arrives afterward, even mail with the blocked label. It can move or copy such a message, mark it as read, or set its category or importance. Forwarding, redirecting, and deleting are beyond what the rule can do. When Dana later asks Claude to read one of those messages, label blocking still applies.